**Working out who on the team can use automated vulnerability scanning**

Marisol handles software licensing for a media company. Three developers and a QA lead have asked for a tool that watches their repositories for security holes and proposes patches, and she has to confirm eligibility before promising anything.

What they're describing is Claude Security, a beta feature built into Claude.ai. Two checks settle her question.

The first is at the organization level: the company must have an active Claude Enterprise account, since that is the eligible plan.

The second is per person: everyone who uses Claude Security needs a seat that includes Claude Code. That applies to the QA lead just as it does to the developers. Marisol should go through the four names, verify that each holds such a seat, and fix any gap before the rollout begins.